The merger-model skill in Anthropic's anthropics/financial-services repository ends with two deliverables. The first is an Excel workbook with six parts: an assumptions tab, sources and uses, a pro forma income statement, an accretion/dilution summary, sensitivity tables and a breakeven analysis. The second is a one-page merger consequences summary meant for a pitch book. Together they form Step 7, the output step of the workflow.